**Two different mistakes, and no clue in the reply**

An escape-room company generates hints with the Claude API from an EKS pod. After a refused login, the on-call engineer changes one setting, retries, and compares response bodies, hoping the wording will shift and point to the fault.

Comparing bodies won't help. The pod uses Workload Identity Federation (WIF), which exchanges an identity token for a Claude API access token. A failed exchange comes back as an opaque `401` with the type `authentication_error` and the message `Authentication failed`, and that response doesn't state why the token was denied.

The deny reason appears in the Claude Console, on the authentication history page at `https://platform.claude.com/keys/workload-identity?tab=history`. The engineer should open that page first and read the reason. For an EKS projected token, the most common cause is an `aud` claim that doesn't match the federation rule.